**Reusing a Claude Desktop MCP configuration in Claude Code**

Configuration written for Claude Desktop or another MCP (Model Context Protocol) client often arrives as JSON like this:

```json
{
  "mcpServers": {
    "example": {
      "command": "npx",
      "args": ["-y", "<MCP_SERVER_PACKAGE>"]
    }
  }
}
```

Claude Code understands this entry shape. Strip the `mcpServers` wrapper, use the key `example` as the name, and pass the inner object to `claude mcp add-json`:

```bash
claude mcp add-json example '{"command":"npx","args":["-y","<MCP_SERVER_PACKAGE>"]}'
```

Before running it, give any `url` entry a `type`, and rename a server whose key strays beyond letters, numbers, hyphens, and underscores.